A new sales hire messages Luis, the operations administrator: she was just added to the regional team but can't yet open its playbook workspace in Claude. Luis wonders whether he has to invite her separately.

He doesn't, because the classic project was shared with a group, a beta feature of Claude's Enterprise plans. Access follows group membership, so people who join the group later get access automatically. Access changes can take up to five minutes to apply, so she may simply need to wait. The same logic runs in reverse: a member who leaves the group loses access unless they have it another way, and deleting the group removes its access to any projects shared with it. A separate delay affects people doing the sharing, since a newly visible group can take a few minutes to appear in the picker.